`DELETE /v1/user_profiles/{id}` comes last in both cases that call for it on Claude Platform: an account closure and a data erasure request. For an end customer who leaves, stop sending the user profile's ID on their requests, and then delete the profile. For one who stays after an erasure request, create a new user profile, switch their requests to its ID, and then delete the old profile. If you offer that customer zero data retention (ZDR), check the rules on replacing a user profile first. A delete can't be undone.